neimo., k-ID's plugin in the Claude marketplace, is presented with this line: "Answer any kids' privacy or age-assurance question for 200+ markets, with the law cited." The listing's claim has three parts. The subject is kids' privacy and age assurance, the coverage is 200+ markets, and the answers come with a citation of the law.